**Saving a curl snippet in our README without a token baked in**

*We want a copy-paste Claude API command for the team wiki and README. Everyone has the `ant` CLI and has logged in. How do we write it so no literal token appears and it still works next week?*

Put a shell command substitution where the token would be:

```bash
-H "Authorization: Bearer $(ant auth print-credentials --access-token)"
```

Each time someone runs the `curl` command, the shell executes the part inside `$(...)` and inserts its output into the header. That output is the access token of the reader's active `ant` profile, refreshed first if it was expired or near expiry. The snippet itself holds no credential. It depends on an `ant auth login` session, so for CI use Workload Identity Federation.